`self-hosted-2026-12-01` is a beta that clients of self-hosted Claude Managed Agents can use, and releases 0.17.0 and earlier can refuse it. When a rollback returns your deployment to one of those releases, remove the beta from your clients. Make the change while the clients are stopped.